**When does the one-hour clock on a thread start?**

*My agent loop on the Claude API runs for about three hours. I was told a message thread gets deleted 60 minutes after it's created, which would land mid-run.*

The limit counts from last use, not from creation. With message threads (beta, Messages API), the conversation, system prompt and tools that a thread holds are deleted no more than 1 hour after the thread was last used.

Treat that hour as an upper limit on retention, and keep your own copy of the conversation. If the API can no longer continue the thread, a continue request returns a 404 error with the code `thread_not_found`. Recover by sending the full conversation, including your new messages, in a new create request with `system` and `tools`.